**Research Documentation and Spec to Implementation**

Research Documentation and Spec to Implementation are specialized skills from the Notion Cookbook that are included in the Notion plugin for Claude Code. Research Documentation is meant for structuring research findings. Spec to Implementation is meant for turning specifications into actionable tasks. Together with Knowledge Capture and Meeting Intelligence, they make up the plugin's four skills.